# Follow-up questions in a Rust museum kiosk

A museum kiosk written in Rust answers visitors' questions about exhibits. When someone taps "Tell me more," Claude has no idea what the topic was, because the kiosk builds a new request containing only the latest message.

The Anthropic Rust SDK (beta) continues a conversation by extending the existing request parameters. Send them by reference with `create(&params)` so that they remain available. Then call `add_message()` twice, once with Claude's reply and once with the visitor's next message, and send again:

```rust
let reply = client.messages().create(&params).await?;
let params = params
    .add_message(reply)
    .add_message(MessageParam::user("Tell me more."));
let reply = client.messages().create(&params).await?;
```

`add_message()` accepts the reply exactly as `create()` returned it. The second request carries the original question, the first answer and the follow-up, and the kiosk repeats these steps for each later turn.